**Did the grant on the Google Cloud key take hold?**

A colleague who has since gone on leave says in a handoff note that he gave Anthropic access to the team's key. The engineer inheriting the project, a lab-inventory assistant, sees the key check fail and wants evidence instead of a note.

For customer-managed encryption keys (CMEK) on Google Cloud KMS, Anthropic uses the key through a grant to its service account. This command checks that grant:

```bash
gcloud kms keys get-iam-policy <your-key-name> \
  --project=<your-project-id> \
  --location=<region> \
  --keyring=<your-keyring-name>
```

It takes the key's name plus its project ID, location and key ring. If Anthropic's service account is absent from the result, one cause to consider is the domain restricted sharing organization policy, which blocks the grant until an exception is added.